Steps, distance, flights climbed, active calories, exercise minutes, and move and stand hours count as activity. A workout's type, duration, distance, heart rate and calories burned form a second group. Vitals means heart rate, resting heart rate, HRV, blood pressure, respiratory rate and blood oxygen. Weight, height, BMI and body fat percentage are body measurements. Sleep spans total time, stages, time in bed and efficiency, while nutrition spans calories, macronutrients, water and any tracked micronutrients. These are the six Apple Health categories that Claude on iOS can read once permitted, in a US-only beta for Pro, Max and Ultra plans.